Rafael works in a private Azure DevOps repository. A senior colleague left three comments on his pull request, and Claude, which has been fixing checks there all morning, hasn't touched any of them.

This can happen during a Claude Code watch, which is Claude's ongoing work on a pull request started by `/ship` or `/steward`. In a private bitbucket.org or Azure DevOps repository, Claude can skip a reviewer's comments until you allow them. Rafael trusts this colleague, so he takes these steps:

1. He adds her as a reviewer on the pull request.
2. After she has commented, he types `/steward` at the Claude Code prompt.
3. He answers yes to `Let Claude act on this reviewer's comments`.

Should he change his mind later, he can edit the answer under `codeHostReviewers` in `~/.claude.json`. The same steps work for a private repository on bitbucket.org.